`memory_20250818`, `bash_20250124` and `wait_20261101` are the single listed `type` strings for the memory tool, the bash tool and the wait tool on the Claude API. Each is a client tool, which means that Anthropic defines the schema and your application executes the calls. None of the three takes a beta header. The wait tool is part of the async tools feature.